# Planning memo: consolidating divisions under a Claude parent organization

**Context.** Our parent organization, which represents the company, is enrolled in Claude centralized management, a beta on Enterprise plans run from admin.claude.com. Several divisions have their own Claude organizations, and we want them under the parent as child organizations.

**Design studio, Team plan on one of our verified domains.** A parent owner or admin can invite it from the Organizations page without outside help.

**Data group, Claude Platform organization bought directly from Anthropic, on a verified domain.** This invite is also self-serve.

**Logistics, Claude Platform organization bought through the AWS marketplace.** It can't join the parent during the beta. An Azure marketplace purchase would face the same limit.

**Sales, existing Claude Enterprise organization.** There is no self-serve invite for this type, so we contact the account team.

**Research, no organization yet.** During the beta a new child organization has to go through the account team as well.

**Sign-in.** The divisions don't all use the same identity provider, and centralized management supports that. One parent can hold more than one single sign-on (SSO) and directory sync (SCIM) configuration, with each domain routed to one or several. Sales has its own domain, which can point to its own provider. The design studio and the data group share a domain but use different providers. Split domains cover that case by sending a single domain to multiple identity providers for sign-in, and we choose who sees each provider at sign-in.

**Finance.** Enrolling in centralized management doesn't change invoicing during the beta.